Subscribers on the Pro, Max, and Ultra plans are the ones Anthropic named, in its Dec 21, 2026 announcement, as having access to a beta that lets Claude design 3D models. The listed platforms are the web, the desktop app, iOS, and Android. The beta feature offered on those three plans and four platforms is Claude 3D Builds.